`_state.json`, located at `.claude/hillclimb/<flow>/_state.json`, is read by the built-in hillclimb adapter, the component that produces `state.json` for the report renderer. When the file contains `perf_fields` or `metrics`, the adapter passes them through. Writing it therefore overrides the columns of `report.html` with no custom adapter involved. Each `perf_fields` entry has an `id` plus an optional `label` and `unit`.

```json
{
  "perf_fields": [
    { "id": "latency_s", "label": "Latency", "unit": "s" }
  ]
}
```